`client.beta().sessions().create(...)` can open a Managed Agents session with an uploaded file already mounted. In the Anthropic Java SDK, this beta call receives `SessionCreateParams`, which names an existing agent and environment, sets async tools, and adds a file resource holding the upload's ID and a mount path. Below, `agent`, `environment` and `file` are objects returned by earlier create and upload calls.

```java
var session = client.beta().sessions().create(SessionCreateParams.builder()
    .agent(agent.id())
    .environmentId(environment.id())
    .asyncTools(BetaManagedAgentsSessionAsyncToolsEnabledParams.builder().build())
    .addResource(BetaManagedAgentsFileResourceParams.builder()
        .fileId(file.id())
        .mountPath("/data.csv")
        .build())
    .build());
```